**What is `output_config.task_budget` for? Is it a hard cap like `max_tokens`?** *Spotted it while reviewing a colleague's Claude agent code.*

It's the parameter for task budgets, and it differs from `max_tokens` in two ways. The first is scope: a task budget is a token budget that spans a full agentic loop, meaning the whole multi-step run of an agent. The second is force: the budget is advisory, so don't treat it as a hard cap.

By contrast, `max_tokens` limits the single Messages API response that it's sent with, and a response that reaches the limit ends with `stop_reason` set to `max_tokens`. Your colleague is using `output_config.task_budget` to set a token budget for the entire loop, not to cut off one reply.